**Checking individual requests on Claude Platform on AWS**

An engineer tracing a single Claude Platform on AWS request may want to know when it ran, which model and workspace it used, how many tokens it counted, and what status it had. The Claude Console records this kind of metadata for each request, though its entries omit both the prompt and the response. A user signed in as Admin finds these entries on the **Logs** page.